Dr. Okafor runs simulations in a research lab and has started using the Model Context Protocol (MCP). She would like to share how her field uses it and hear from peers, without committing to write specification text or code.

An MCP interest group suits her, since interest groups identify and discuss problems and produce problem statements, use cases and recommendations. The MCP project has seven of them: Agents, Authorization, Enterprise, Financial Services, Scientific Computing, Security, and Tool Annotations. Scientific Computing is the one whose name matches her work, and she may also take part in others as her time allows. Membership is not required to participate. She can join the Discord channel that the group's charter names and attend the call listed on meet.modelcontextprotocol.io.